**Monty and pctx in MCP programmatic tool calling**

Monty and pctx are two example sandboxes for Model Context Protocol (MCP) programmatic tool calling, or code mode, where model-written code calls MCP tools. Monty sandboxes Python: it is a minimal Python interpreter built for AI use cases, has no I/O by default, uses Rust as its host language, and is experimental. pctx sandboxes TypeScript: it brings code mode concepts into a library with low-level Rust support, works with a Python or Rust host, and is early-stage. Both are examples, not endorsements, so evaluate their maturity for your use case.